**Our idea for an MCP change has no SEP number yet, and our Working Group hasn't signed off. I assumed that locks us out of the review queue entirely. Right?**

Only partly. SEP-3398, the Model Context Protocol release cycle proposal accepted on 2026-10-14, has two kinds of entries in the SEP review queue, with different link requirements.

A formal review entry has to link to the canonical upstream SEP pull request in the main MCP repository. A pre-review entry, which asks for early guidance, may link to an initial proposal that has neither an upstream SEP number nor completed group approval.

Your draft can therefore be listed for pre-review as it stands, if a Working Group lead or designated Core Maintainer requests it. Formal review has to wait for group sponsorship and the canonical PR.